The `planning-goals` skill in Anthropic's anthropics/commerce-agents repository sets two rules for a shopping plan after it has been presented. A change to one step touches that step only; the rest of the plan, including the customer's earlier edits, stays as it was, and Claude is to re-present the plan after the change. Once the customer says add, buy or check out, Claude is to put in the set they named, whether a step, an item or the whole plan, and say in one line what went in.